"Help me build a /manager-review skill" is a prompt opening that makes the output of Claude Cowork a reusable process. The administrator authors the skill once, and every manager inherits the same steps. Naming those steps in sequence (gather input, score, then draft) tells Claude the order the cycle instructions expect, so the skill matches the process managers were already trained on.